Removing boilerplate code lets a financial team spend its effort on business logic and build Claude-powered autonomous AI agents faster. That is the purpose Anthropic's financial services guide gives for one of the technologies it lists as supporting agentic development on AWS: an open source software development kit (SDK) named Strands Agents.